"I have a client ID and a secret from Zoom, but how does my bot turn them into something it can call the API with?" asks Omar, who runs IT for a small architecture studio.

Zoom's `chatbot-nodejs-quickstart` does this with a token-generation function, shown in the Team Chat samples reference of the Zoom plugin for Claude in Anthropic's `knowledge-work-plugins` repository. The function joins the two values as `CLIENT_ID:CLIENT_SECRET` and base64-encodes the result. It sends a POST to `https://zoom.us/oauth/token` with the header `Authorization: Basic <credentials>` and the body `grant_type=client_credentials`. The chatbot token comes back as `access_token` in the JSON response.

```javascript
async function getChatbotToken() {
  const credentials = Buffer.from(
    `${CLIENT_ID}:${CLIENT_SECRET}`
  ).toString('base64');
  
  const response = await fetch('https://zoom.us/oauth/token', {
    method: 'POST',
    headers: { 'Authorization': `Basic ${credentials}` },
    body: 'grant_type=client_credentials'
  });
  
  return (await response.json()).access_token;
}
```